After a merger, a logistics company runs its shipment-tracking assistant in two places, one on Amazon Bedrock and one on Microsoft Foundry. The lead developer wants both to measure prompts before sending them and wonders whether that ability exists only on Anthropic's own API.

Token counting, which determines how many tokens a message contains before it goes to Claude, is a stable feature. All active models support it on the Claude API. It is also stable on Amazon Bedrock, Claude Platform on AWS, Microsoft Foundry, and Claude Models on Google Cloud in both the Anthropic managed and Google managed forms.

One route differs. On Amazon Bedrock's bedrock-runtime, counting goes through Amazon Bedrock's `CountTokens` API. The company can keep the measuring step in both deployments, and it calls `CountTokens` if the Bedrock side uses bedrock-runtime.